**Q: I assume `always_ask` on the glob tool's permission policy takes some settings inside it, like options for the confirmation. What fields do I fill in?**

None, because it has no fields. In the Anthropic Terraform provider's `anthropic_beta_bedrock_agent` resource, which defines a Managed Agents agent on Amazon Bedrock, `permission_policy` controls whether a tool's calls are auto-approved or require confirmation. For the `glob`, `grep` and `read` tools under `tools.agent_toolset_20260401.configs`, the policy's three attributes, `always_allow`, `always_ask` and `auto`, all have nested schemas with nothing in them. You write the attribute as an empty object:

```terraform
configs = [
  { glob = { permission_policy = { always_ask = {} } } },
  { grep = { permission_policy = { auto = {} } } },
]
```